**Code Review: note on still-open findings**

Code Review added a note to its follow-up reviews, as recorded in the Claude Code 2.1.268 changelog. The note sits under the list of still-open findings. It explains that resolving a finding's thread, not just replying to it, is what stops later reviews from counting that finding as open.